Someone who wants insights about people, productivity and business impact while working in Claude can find an integration for that purpose in the Claude marketplace. It draws on people and work data, it needs a Vee subscription, and its page offers an "Add to Claude" link. The integration is Visier, listed at claude.com/marketplace/plugins/visier.